The Microsoft 365 connector for Claude Desktop in Claude for Government runs locally on every member's machine. A member signs in with their own Microsoft account, and Claude Desktop then calls Microsoft Graph straight from that device. Those calls and the member's sign-in tokens travel only between the device and Microsoft, and no Anthropic service sits in their path. Once Claude reads mail or a file into a conversation, that content is handled like anything else the member sends to Claude.